**I run Claude Code non-interactively, and one of my MCP servers sometimes asks for input mid-call. Nobody is there to answer, so the call times out. What does Claude get told when that happens?**

Claude Code 2.1.310 changed the error for this case. It applies when an MCP tool call times out in a non-interactive session while the server's elicitation, its request for input, is still unanswered.

From that version, the error message tells Claude two things: no answer came, and the call should not be repeated. The change is tied to both conditions together, a non-interactive session and an elicitation left unanswered at the moment the tool call times out.